**I allow one refusal retry per user message in my multi-agent app on the Claude API, and it runs out too early. What should I be counting?**

Count per request. A single user turn doesn't always map to a single API call, and it can yield several refusals (200 responses with `stop_reason: "refusal"`). An agent and its subagents are one example: the agent may be refused, and so may its subagents, all while serving the same user message.

Give each request its own retry budget. Also make each retry different, by editing the declined turn or, where the refusal category allows it, using a fallback model, because the same request to the same model usually gets refused again.